A developer building a grant-proposal writer on the Claude API keeps seeing drafts stop halfway. He plans to let Claude finish them in follow-up requests, and he is filling in his team's internal reference sheet, which records how each API feature treats data.

The feature to record is Resumable Messages, a beta enabled with the `resumption-2026-10-08` header. It pauses a long assistant turn and returns a resumption token that a later request uses to continue.

His sheet needs two entries. First, Resumable Messages are eligible for zero data retention (ZDR). Second, that eligibility does not override the model: a model's own data retention requirements remain in force when the feature is used. An accurate entry therefore notes the feature as ZDR-eligible and lists the chosen model's retention requirements separately.